**End of access to the standalone Claude Science app**

The standalone Claude Science desktop app closed to its users on December 16, 2026, and Enterprise organizations kept access until January 8, 2027. Claude Science itself continues as a beta inside Claude. For members of a Team or Enterprise organization, the switch isn't automatic: Claude Science has to be available for the organization, and an admin has to turn it on. Admins can point members to claude.ai/move-claude-science, where they bring saved app work into Claude without needing the old app.